**Troubleshooting storage setup for Enterprise Frontier Safeguards on Google Cloud**

These entries apply to platforms that serve Claude to end customers from a Google Cloud project with Enterprise Frontier Safeguards (EFS, in beta; Preview on Google Cloud).

**Buckets or keys won't save with a Console Admin API key.** That credential type is unable to save them, even though these are Admin API calls. Clear the API key variable and sign in with admin access using the `ant` CLI:

```bash
unset ANTHROPIC_API_KEY
ant auth login --profile admin --admin
export ANTHROPIC_AUTH_TOKEN=$(ant auth print-credentials \
  --profile admin --access-token)
```

**A call that worked earlier now returns a 401 error.** The admin access token has a short lifetime. Rerun the `export` command above and retry.

**A saved bucket or key isn't `active` yet.** Anthropic checks every bucket and key after you save them, and this typically lasts around half an hour. Read the settings again until each one reports `active`. In the Python SDK, using the number of the project that calls Claude:

```python
import anthropic

client = anthropic.Anthropic()

controls = client.beta.organization.providers.google.projects.data_controls.retrieve(
    "123456789012"
)
print(controls)
```

**A check failed.** The response names the problem. Correct it, then save the settings a second time with `data_controls.update`.

**Bucket notifications exist, but nobody gets alerted.** Notifications on the `review-cases/` and `review-notices/` prefixes publish a message to the `efs-cases` Pub/Sub topic whenever a file there is added or updated. Creating them does not connect the topic to your team. Make a Pub/Sub subscription for your ticketing or on-call tool so that a Safety Case or Safety Notice reaches someone.